The Claude Security plugin makes no model calls of its own, so a scan inside a Claude Code session requires no separate API key and no provider setting. The agents that hunt for vulnerabilities, verify findings, and write and review patches all run on your session's model. To use a different one, run `/model` in the session before you start the scan. The exception is a few supporting steps, which use the `sonnet` model alias.